**I'm new to this and mostly want to grab the slides people present in Zoom calls. What does the Zoom plugin's sample RTMS setup use for shared screens?**

It requests HD JPG images at one frame per second. Screen share is set in the `deskshare` block of `mediaParams`, the object that holds the complete RTMS media configuration in the partner-built Zoom plugin from Anthropic's knowledge-work-plugins repository:

```javascript
deskshare: {
  codec: 5,         // JPG
  resolution: 2,    // HD
  fps: 1
},
```

Here `codec: 5` stands for JPG, `resolution: 2` stands for HD, and `fps: 1` is the frame rate. Those values fit your slides case: the plugin's RTMS reference describes JPG as good for static slides and lists 1-5 FPS for static content, against 15-30 for animations.